**Eval, probe, logs or count: matching a route to a change**

The four routes for measuring a latency change on a Claude API workload each fit a kind of change:

- The whole eval (the project's quality test) fits anything that changes what the model sees or writes across a task.
- One request shape, timed with a probe, fits caching, a shorter prompt or a per-call setting.
- The logs fit changes that act on the shape of traffic.
- A count on recorded runs fits a limit.

The right pick is the cheapest route that can see the change. A probe timing still leaves quality to be checked on the eval.